Midway through a long portfolio backtest, a trading-research assistant on Claude Fable 5.1 has finished every side task. Its developer has two questions: how does the model pause, and is the backtest lost if it simply replies and stops?

Async tools on the Messages API provide a wait tool for the pause. The application declares it in `tools` and answers it. When Claude Fable 5.1 has nothing else to do or say until a result arrives, it calls that tool. Claude can also end its turn, for instance to answer the analyst. Neither choice closes the backtest call, which the app answered earlier with a `tool_result` block marked `status: "running"`. The call keeps running until its outcome arrives in a later message. The feature is stable on select models.